**Changing Claude Code settings without restarting**

You can adjust a hook or another setting partway through a Claude Code session and keep working, because the session picks up the saved change once a short file-stability delay has passed. The file doesn't have to exist at launch, and neither does the project's `.claude/` folder. Versions earlier than v2.1.257 missed edits inside a `.claude/` folder made mid-session. This restart-free behavior applies to edits of `settings.json`.